**OK, my Java client for Claude on Bedrock builds fine. Now how do I send a message and print just the text?**

Build a `MessageCreateParams`, pass it to `client.messages().create(params)`, and stream the content blocks. This example uses Anthropic's Java SDK with Claude Opus 4.6 on Amazon Bedrock:

```java
AnthropicClient client = AnthropicOkHttpClient.builder()
    .backend(BedrockBackend.fromEnv())
    .build();

MessageCreateParams params = MessageCreateParams.builder()
    .model("us.anthropic.claude-opus-4-6-v1")
    .maxTokens(1024)
    .addUserMessage("Hello!")
    .build();

client.messages().create(params).content().stream()
    .flatMap(block -> block.text().stream())
    .forEach(textBlock -> IO.println(textBlock.text()));
```

The `flatMap` step pulls out the text blocks, and `forEach` prints each one. Watch the SDK version: the latest one sends API version `2026-10-21` by default, which models numbered 4.6 or lower don't support on Bedrock. Those requests can return a 400 error, so pin the last major version before it.